Two analysts on Priya's data team reported that their terminal assistant had quit on them. One pasted a line explaining the exit. The other swore that nothing had been printed at all and the program had simply closed. Priya, who supports the team's tooling, wondered whether these could be the same kind of failure.

They could, if the two run different versions of Claude Code. Before v2.1.236, Claude Code exited without printing any message after its terminal interface hit an error it couldn't recover from. From v2.1.236 on, that kind of exit prints:

```text
Claude Code exited after an unrecoverable interface error (<error>).
```

So on a version older than v2.1.236, a silent exit doesn't rule out an interface error. To recover from this kind of exit, the analyst starts Claude Code again and runs `claude --resume` in the same directory to continue the conversation.